The AI-Assisted Agent Generation Template in the plugin-dev plugin recommends a two-stage workflow: "Start with generation, then refine manually for best results." It lists five cases in which the author should edit a generated agent by hand. These are a need for very specific project patterns, a requirement for custom tool combinations, a wish for a unique persona or style, integration with existing agents, and a need for precise triggering conditions.